A technical writer is revising an onboarding handbook for an app built on Vuetify. He must confirm how a component behaves in the release that the app uses, what changed in that release, and how a newcomer installs the framework. He wants his AI assistant to fetch these answers from the docs.

Vuetify MCP, the official hosted Model Context Protocol server for Vuetify, has documentation tools for this, and its public documentation tools work with no account. Three of them work by version: `get_component_api_by_version`, `get_directive_api_by_version` and `get_release_notes_by_version`. Setup is covered by `get_installation_guide`, and features by `get_feature_guide` and `get_feature_guides`. Common questions come from `get_frequently_asked_questions`, and the set also includes `get_exposed_exports`. His handbook work calls mainly for the component API, release notes and installation tools.